A travel booking assistant reaches checkout. The developer wants to tell Claude "confirm the total in this reply" and also hand it a payment tool, so both go into one message that expires after the turn. The Messages API answers with a 400 error.

The expiring message is a turn-scoped system message (`role: "system"` with `clear_at: "next_user_message"`, a beta needing the `mid-conversation-system-clear-at-2026-08-21` header). It accepts text only: `content` is a string or one or more `text` blocks. A `tool_addition` block, a `tool_removal` block or `output_config` on it returns a 400 error.

Split the two jobs. The reminder stays turn-scoped:

```json
{
  "role": "system",
  "clear_at": "next_user_message",
  "content": "Confirm the total price in this reply."
}
```

The payment tool's `tool_addition` block goes in a separate `role: "system"` message without `clear_at`. Mid-conversation tool changes are also in beta.